A wildcard `subject_prefix`, written `repo:your-org/your-repo:*`, has one intended use in an Anthropic federation rule for GitHub Actions Workload Identity Federation: covering several event types from the same repository with a single rule. The need arises because the token's `sub` claim ends in `ref:...`, `environment:...` or `pull_request` depending on the event. Pair the wildcard with a `claims.ref` constraint. In all other cases, keep the rule as specific as the workload allows.

```json
"match": {
  "subject_prefix": "repo:your-org/your-repo:*",
  "audience": "https://api.anthropic.com",
  "claims": { "ref": "refs/heads/main" }
}
```